The Correlation Id is a value shown in the `Tag: 9n156` error dialog that the Claude Office add-in can display on Outlook for Mac, when the host's auth broker can't complete. The claude-for-msft-365-install plugin's Entra app guide states where it can be looked up: it resolves in the organization's own Entra sign-in logs. It is not resolvable in Anthropic's logs, so an admin investigating the failure searches for it in their own tenant.